**Giving Claude memory that lasts between sessions**

*Q: I'm building on Claude Platform and I'd like Claude to keep notes from one session and read them in the next. Is there something ready-made, and where does the data live?*

A: Use the memory tool, which lets Claude both read and write memory across sessions. Memory is a client tool: Anthropic publishes its schema and trains Claude on it, but it runs where your code runs rather than on Anthropic's infrastructure. The data lives in storage that you provide. To cut down the wiring, four of the SDKs include a helper that handles Claude's memory calls against that storage. You don't write the schema, but supplying the storage and running the tool remain your application's job.